**What should the console look like when the thinking summary stream works?**

*Q: Checking my Python test run against something. I request summarized thinking from Claude Opus 5.6 and print the block type whenever a block opens. What output is normal?*

Printing `event.content_block.type` at each `content_block_start` event gives you one label per block:

```python
if event.type == "content_block_start":
    print(f"\n[{event.content_block.type}]")
```

With the deltas printed too, you see `[thinking]` and the summary, then `[text]` and Claude's answer. For a question about a $120 jacket with 25% off, a $15 coupon and 8% tax, an illustrative run reads:

```text
[thinking]
Compare both orders. Discount first gives $75.00, and coupon first gives $78.75. Add 8% tax to the lower one.
[text]
**Apply the 25% discount first, then the $15 coupon.** You'll pay **$81.00**. ...
```

If Claude skips thinking, the output begins at `[text]`.